**Ops here, not a programmer.** We're moving a Java app that uses Claude behind a proxy next week. Must I file a ticket for the developers to change their Anthropic SDK setup?

Probably not. The Anthropic Java SDK client follows the JVM's proxy settings by default, so supplying a setting such as `-Dhttps.proxyHost` to the JVM routes it through the proxy with the code untouched.

Developers get involved when the proxy should be set in code instead. They pass a `java.net.Proxy` object, holding the hostname and port, to the builder's `proxy()` method:

```java
AnthropicClient client = AnthropicOkHttpClient.builder()
    .fromEnv()
    .proxy(new Proxy(Proxy.Type.HTTP, new InetSocketAddress("proxy.example.com", 8080)))
    .build();
```

A password-protected proxy also needs a `proxyAuthenticator()` call on that builder.